Two developers at a logistics company disagree in a code review. One is adding a Model Context Protocol (MCP) server that classifies shipping complaints, and he has it ask the client's model for each classification because an older server in the repository does the same. His reviewer thinks he copied an outdated pattern.

The reviewer is right. The pattern is MCP Sampling, in which a server requests LLM generations through the client, and it is deprecated as of protocol version `2026-07-28`. The guidance covers both servers. New implementations SHOULD NOT adopt Sampling, so the complaint classifier should call an LLM provider's API directly from the start. Existing implementations SHOULD migrate to integrating directly with LLM provider APIs, so the older server belongs on the migration list too.